The English language arts teacher plan (`id: teacher_plan`) is the teacher-facing document that Anthropic's `k12-lesson-differentiation` skill produces to cover all tiers. It has a maximum of 3 pages, which in practice means a length budget of about 1,200 words rendered. To meet that budget, Claude is told to tighten the tier sections and the overview before touching the closers: Flexible Grouping, Why this works and Next Steps.